**Backdrop: Animated Backgrounds for Claude Desktop**

Backdrop is a plugin listed in the Claude marketplace and made by the developer BasaltLabs. Its listing describes it as "An open gallery of animated backgrounds for Claude Desktop." The gallery is the collection of moving backgrounds that a person browses in order to choose one, and Claude Desktop is the application in which the chosen background is displayed.

According to the listing, using a background takes two actions. A person first picks an animation from the gallery and then pastes the command that belongs to it. Once the command has been pasted, the animation moves behind the chat. The place where this happens is specific: the background appears in the Code tab of Claude Desktop.

Choosing an existing animation is one of two paths that Backdrop offers. The other is to create one. The listing says that users can make their own background for free and share it. A person can therefore take part in Backdrop as someone who selects a ready-made background, as someone who makes and shares a new one, or as both.

In short, BasaltLabs supplies the plugin and its open gallery, a pasted command puts a selected background in motion, and the Code tab of Claude Desktop is where the result is seen.